A security team that wants to see what Anthropic will set up in its AWS account for Enterprise Frontier Safeguards (EFS) can read the published CloudFormation template. It defines seven IAM roles for Anthropic to assume, a KMS key, and one S3 bucket holding retained data, transcripts and review files. Reading is all that the published version is for: the placeholder `o-xxxxxxxxxx` replaces Anthropic's real AWS organization ID. When the time comes to deploy `customer-bucket-setup.yaml`, use the version that the Claude Console supplies.